Before a meeting with a prospective customer, a sales representative wants a slide deck and a follow-up email that reflect how that company presents itself. Collecting the logo, working out the color palette and typefaces, and describing the company's tone to Claude by hand would take most of his afternoon.

Brandfetch, a plugin in the Claude marketplace, is meant for this kind of task. According to its listing, Brandfetch pulls a brand's full identity into the conversation, and it names four parts of that identity: logos, colors, fonts, and voice. With those in the conversation, the listing says, Claude can generate decks, emails, and assets "grounded in how a company actually looks and talks." For the representative, that means the deck and email can draw on the prospect's real brand details, supplied by the plugin inside the same conversation where Claude writes them.